Claude can convert a written investment memo into a PowerPoint presentation for a committee meeting. It restructures the memo's content into slides and creates charts that illustrate key findings. A follow-up prompt can set the outline, for example six slides: a title slide with the recommendation, business model overview, competitive comparison with charts, financial performance trends, valuation summary, and investment thesis. The memo workflow that precedes the conversion uses capabilities available to Claude Enterprise customers.